**Q: I'm adding penalties to my agent grader for extra steps, wrong tool calls and slow runs, plus some partial credit. Anything I should watch out for when I pick the weights?**

Check that the weights don't make a degenerate policy the best-scoring one, meaning a strategy that wins points without doing the task. That warning comes from the audit checklist in the eval-audit-and-sweep skill, in Anthropic's cwc-workshops GitHub repository. It covers graders that award partial credit or apply penalties for extra steps, wrong tool calls or slow completion. The failure it describes is specific: if the penalties for trying and stumbling add up to more than the reward for eventually succeeding, "do nothing" becomes the highest-scoring strategy. Compare what an agent scores for a clumsy but successful run against what it scores for never acting.